A developer who launches Claude Code 2.1.325 from a directory above a `--plugin-dir` plugin will find that the plugin's `.claude/skills` folder is not loaded. The recommended remedy is to launch from the plugin folder itself. This behavior is a deliberate change in that release, and it concerns what the changelog calls nested skill loading.